**403 in MCP tunnel setup, message by message**

403 has three fixes in the setup log of a Claude Enterprise MCP tunnel, chosen by the message text.

| Message | Action |
| --- | --- |
| `Permission denied` | Run setup with a new token. You stored another API key, or your plan or compliance configuration rules out tunnels. |
| `Tunnel management API is not enabled` | Contact your Anthropic account team. |
| Anything else | Check each restriction that your organization uses, since a new token doesn't help. |

For the IP allowlist and Tenant Restrictions, apply the fixes for `HTTP 403 Forbidden`.